**Claude cloned my GitHub repo in a Cowork task without trouble, but `git push` fails. I figured if clone works, push should too.**

The two are treated differently in tasks with restricted network access. Claude Desktop v5.11492.0 (2026-11-12) changed GitHub access in those Cowork tasks to clone and fetch only. From that release, `git push`, Git LFS and SSH remotes no longer worked in them, so a successful clone followed by a failed push is the expected pattern. The limit applies to tasks whose network access is restricted. Deployments that use the organization's own model provider saw no change from this release.